**Our reps shouldn't be browsing each other's leads. If one of them connects Supersei to Claude, whose leads can Claude see?**

Claude sees what that rep's role allows. According to the Supersei CRM listing in the Claude marketplace, Claude signs in with the user's Supersei email and inherits the role attached to that user. The listing describes three levels: an agent sees their own leads, a manager sees their team, and an admin sees the organisation. A rep with the agent role would therefore have Claude working with that rep's own leads, while a manager asking a similar question would get a view of the team.